A federation issuer (`fdis_...`) registers an OpenID Connect identity provider with your Anthropic organization for Workload Identity Federation. It carries two settings: an issuer URL and a JWKS source, which tells Anthropic how to get the public keys that verify JWT signatures. The issuer URL has to be the exact value of the `iss` claim in the provider's JWTs. Two examples are `https://token.actions.githubusercontent.com` and `https://oidc.eks.us-west-2.amazonaws.com/id/EXAMPLE`.